**Claude's enterprise search onboarding recommends a connector, but it refuses to connect for me. Is something broken on my end?**

Possibly, but the cause may also sit with your organization. For enterprise search on Team and Enterprise plans, first check that an Owner has enabled that connector at the organization level. Confirm that you hold an active account with the service you're linking. Make sure your organization's policies don't block third-party integrations, and verify that you finished the authentication flow properly. If the connector still fails after those four checks, contact your administrator or IT department.